If a mod that an organization requires stops running in Claude Code, new work is refused with a single message for as long as the engine reports the stop. The refusal ends when the mod is running again or has ceased to be required. No report of this kind reaches the guarding plugin on a person's own machine, and until the engine needs them the responsible hooks count as absent. They are the first four hooks of the built-in `sec-default` copy: `state.set`, `turn.step`, `tool.run` and `!ui.resolve`.